**Tools in the Cloverleaf integration for Claude**

The Cloverleaf integration for Claude, which brings personality insights and assessment-based coaching into Claude conversations, provides six tools. Its Claude marketplace listing names them as follows:

- `fetch`
- `fetchUserPersonalityDynamicsPairs`
- `renderCoachingFocus`
- `renderRelationshipDynamics`
- `search`
- `startCoachingPlan`

Using the integration requires a Cloverleaf account with completed assessments, connected through a browser sign-in (OAuth).